Fiona Fung's talk at Code w/ Claude SF 2026 covered how to run an AI-native engineering org, and it ended with a question for engineering leaders. Fung, Director of Engineering for Claude Code and Claude Cowork, urged them to ask themselves: "what's one piece of your engineering workflow that you might consider automating or even dropping altogether?" The question asked for a single piece of the workflow and left two outcomes open, automating it or removing it.